**The response to my plugin upload has both `id` and `plugin_id`. Aren't those the same thing?**

They identify different objects. In the PluginVersion object returned by the Claude API's Create Plugin Version endpoint (Claude Enterprise organizations only), `id` is the ID of the version that was just stored, and `plugin_id` is the ID of the Plugin it belongs to. The prefixes tell them apart in this sample response excerpt:

```json
{
  "id": "pluginver_01KaZmQpRsTuVwXyZ2b4c6d8",
  "plugin_id": "plugin_01JyHfbRkZvD1gW7oTqXc3Ne"
}
```

Here the version's ID begins with `pluginver_`, while the Plugin's ID begins with `plugin_`. The path `/v1/organizations/plugins/{plugin_id}/versions` takes the Plugin's ID, so use the `plugin_` value there when you upload another version.